**Helping Claude resume after a compaction in Claude Code**

During a long task in Claude Code, compaction drops a lot of detail from the conversation. The fix is to hand Claude a brief list of the working files as soon as compaction finishes, so work continues from the same spot instead of from a cold start. Set this up as a hook on the SessionStart event with the `compact` matcher, and have its command print the summary; that output goes back into context. Avoid PostCompact for this purpose.